A release engineer at a property-management firm maintains the page that puts the support phone inside the company's CRM. He is writing a checklist for future changes and asks whether anything beyond the event handlers needs watching when the embedded phone's version changes.

The Smart Embed CRM integration scenario for Zoom Contact Center gives him one item. This scenario, in the contact-center skill of the partner-built Zoom plugin in Anthropic's knowledge-work-plugins repository, embeds the Contact Center softphone in a CRM through a Smart Embed iframe, with screen-pop and contact lookup. Its final step reads: "Keep feature flags aligned with Smart Embed version path."

The step follows loading the iframe, handling postMessage events such as `zcc-init-config-request`, and returning contact search results. On his checklist, the engineer pairs the two settings, so that whenever the Smart Embed version path changes he checks that the feature flags still match it.